The CRDT pattern with Y.js is what the Zoom plugin's Collaborate mode guide recommends for collaborative editing in Zoom Apps, such as text and whiteboards, because it gives conflict-free resolution. It relies on the `yjs` and `y-webrtc` packages. The app creates a `Y.Doc` and a `WebrtcProvider`, using the meeting UUID as the room name and supplying a `signaling` server URL.

```javascript
import * as Y from 'yjs';
import { WebrtcProvider } from 'y-webrtc';

const meetingUUID = await zoomSdk.getMeetingUUID();

const ydoc = new Y.Doc();
const provider = new WebrtcProvider(meetingUUID.meetingUUID, ydoc, {
  signaling: ['wss://your-signaling-server.com']
});
```